**Four Assumptions About Claude Code Settings, Checked**

Claude Code lets users choose a model, which fixes the capability range, and an effort level, which governs how much work Claude does on a request. Lydia Hallie's July 7, 2026 article on these settings complicates several natural assumptions.

**"High effort wastes tokens on easy jobs."** Hallie writes that higher effort makes Claude more predisposed to verify correctness or double-check further hypotheses, yet it generally won't artificially inflate usage for simple tasks. She adds that Anthropic's team pays close attention to "overthinking" in model training, since it degrades effectiveness.

**"The bigger model is always the better choice."** Routine work belongs on a smaller model. Her examples are edits that can be described precisely, mechanical changes and questions about code already in context. After a routine stretch on the larger model, dropping down increases speed and typically lowers cost without affecting output quality.

**"The cheaper per-token price always means a cheaper task."** On harder, multi-step work the smaller model burns iterations near the limit of its ability, while the larger one reaches the same quality bar in fewer steps. When a task genuinely stretches the smaller model, the larger model's total cost per task can be lower.

**"Enough effort closes any capability gap."** A larger model can accomplish tasks that a smaller one cannot even at the highest effort settings. Hallie says this is most pronounced with Fable (the article names Claude Fable 5 among the larger models), which pulls furthest ahead on long, multi-step work. Anthropic's testing found that Fable finished jobs Opus and Sonnet can't reach at any effort level. Because Fable has the highest per-token cost, she recommends saving it for tasks that need it.